# Troubleshooting: Add Federation Rule Workspace (Claude API, beta)

This entry covers problems with `POST /v1/organizations/federation_rules/{federation_rule_id}/workspaces`, the call that enables a workload identity federation rule for a workspace.

**The credential is refused.** Check what kind it is. Admin API keys are not accepted on this endpoint. Switch to an OAuth access token scoped `org:admin`, which comes from `ant auth login --scope org:admin` or from a workload identity federation rule.

**The response is HTTP 400.** Find out whether the rule has been archived. The endpoint rejects archived rules with a 400 status.

**The response is HTTP 403.** Read `error.details.error_code` in the response body. The endpoint lists the code `sandbox_egress_restricted` with status 403. The Claude API's general HTTP errors can also come back from this call, so look at the code before assuming which error you received.

**The token has `org:admin`, yet a particular rule can't be managed.** Look at the rule's `oauth_scope`. An OAuth token can manage rules whose scope is `workspace:developer` or `workspace:inference`. For a rule with a different scope, you may need a Console session.

**Enablement succeeded, but token exchange into the workspace is rejected.** Check whether the rule's target service account is a member of that workspace. The enable call skips this check, so it can return success for a non-member, and the rejection surfaces only at exchange time. In the default workspace the target is a member implicitly, so missing membership is an explanation only for other workspaces.